A north star, in Claude Tag, is one ambitious, measurable goal that a person posts in a channel Claude reads and pins there. Once it is set, Claude in that channel can propose work toward the goal on its own. Setting a north star is one way to handle proactive or scheduled work, for which the user should tell Claude what it owns and where the human makes the decision.